Five causes of an empty Zoom App panel can be checked in about a minute. The app URL may lack HTTPS or fail to open directly in a browser. Marketplace may not allowlist the exact host, and a differing subdomain counts. A redirect loop may exist, visible in the network tab as repeated 30x responses. CSP or X-Frame-Options headers may be blocking use in Zoom's embedded browser. Finally, the app config may hold a local tunnel URL other than the tunnel now active. The Zoom plugin's Zoom Apps SDK preflight runbook groups these checks as "Blank Panel Triage (60s)".